Scheduled checks and updates, along with the use of inventory software together with store, accounting and team chat connectors (links between Claude and other apps), make up one key feature in a Claude marketplace listing. The aim is to let a user work across their tools. The listing that makes this claim is for Katana Cloud Inventory, which serves product businesses.